Risk detection, the self-hosted Claude Managed Agents feature that runs checks on agent sessions and flags risky ones, has three limits. The first is age: a reviewed session can be up to 28 days old. The second is size, since checks skip very large sessions. The third is spend, which is limited to $2,000 USD a day at list prices.